Advertisers who want to create, manage and analyze advertising campaigns on TikTok while working with Claude can find a plugin for that purpose in the Claude marketplace. Those three activities, creating, managing and analyzing, are how the marketplace page summarizes what the plugin is for. The plugin is called TikTok for Business, and its page is at claude.com/marketplace/plugins/tiktok-for-business.